Each month, a crane operators' school runs three groups of trainees through a practice rig built in Unity. Dagny, who manages the program, wants a real teacher present inside the practice environment, and she wants each trainee to land in the session that belongs to their own group.

The partner-built Zoom plugin in Anthropic's knowledge-work-plugins GitHub repository lists this case among its Unity scenarios for the Zoom Video SDK, under the name "Training simulators with live instructor". The scenario has two parts. First, instructor-led sessions are embedded into the simulation environment, which puts the teacher where the trainees practice. Second, joins are tokenized, meaning a participant enters with a token, and those joins are mapped to training cohorts.

A cohort is a group of trainees who learn together. For Dagny's school, each of the three groups is a cohort, and its tokenized joins map to it.